**`"resultType": "input_required"` for a missing value**

`"resultType": "input_required"` lets a Model Context Protocol server ask for a required value that a tool call lacks, in place of failing the call. Under SEP-2322 (Multi Round-Trip Requests, created 2026-02-03), the result holds an `inputRequests` entry whose `method` is `elicitation/create` and whose `params` contain a `message` and a `requestedSchema`. The example asks for the Resolution field needed to resolve an Azure DevOps bug. The SEP is Final, and the current specification governs any later changes.

```json
"result": {
  "resultType": "input_required",
  "inputRequests": {
    "resolution": {
      "method": "elicitation/create",
      "params": {
        "message": "Resolving Bug #4522 requires a resolution. How was this bug resolved?",
        "requestedSchema": {
          "type": "object",
          "properties": {
            "resolution": {
              "type": "string",
              "enum": ["Fixed", "Won't Fix", "Duplicate", "By Design"],
              "description": "Resolution type for this bug"
            }
          },
          "required": ["resolution"]
        }
      }
    }
  }
}
```